The treasurer of a small tenants' association in the Bronx has almost no budget, and any recurring charge needs a vote of the members. A volunteer suggests pulling city records into Claude for their research, and the treasurer's first question is what it will cost and whether someone must hand over a card number.

For Akil — New York City, the plugin that brings New York City public records into Claude, the connection costs nothing. Its listing states: "Connecting to Akil is free. No credit card or paid Akil plan is required." The account that Akil creates for a new user at sign-in is also free. One condition remains on the other side: Claude may have its own plan or workspace requirements. The treasurer should therefore confirm what the association's Claude plan or workspace requires, since Akil's free connection doesn't settle that.